**Need numbers. What output token cap do I start with for high-effort jobs on Claude Opus 5.6? We're on the Java SDK.**

The setting is `max_tokens`, written `maxTokens` in Java and PHP and `MaxTokens` in C# and Go. Start at 128,000 for agentic coding or 64,000 for other work at `xhigh` or `max` effort, where effort is the setting that influences how much the model thinks. With limits that large, stream the response.

The numbers are high because the cap covers more than the visible answer. Claude Opus 5.6's thinking counts toward `max_tokens`, so a low limit carried over from an earlier model can cut off a long turn.